The MCP Infrastructure Working Group builds shared infrastructure and automation for the Model Context Protocol project, and consistency is one of its success criteria. The same roles and the same approval rules should be applied consistently across the supported systems. The group does not set those roles or rules. Governance defines who can do what, and the Infrastructure Working Group implements those decisions.